Cowork, a tool designed for non-developers to automate file and task management, is cited in Anthropic's 2026 Agentic Coding Trends Report as a sign that coding is already spreading beyond engineering. The report predicts that new form factors and interfaces will open agentic coding to non-traditional developers in fields such as cybersecurity, operations, design and data science.